A phone or computer that you no longer have may remain able to use the website logins you stored in Claude. When the device disappears together with the passkey that you confirm sign-ins with, log that device out of Claude. The control for this is in Settings > Account. The advice applies to Claude's saved logins, a beta feature that is gradually becoming available to US users on Pro, Max, and Ultra plans.